An error after switching to Claude Opus 5.6 can come from asking for a speed that the request can't have. Availability of fast mode should be checked before the switch. Claude Opus 5.6 supports it on both the Google managed and the Anthropic managed forms of Claude Models on Google Cloud. Wherever fast mode is unavailable for the request, the setting that triggers the failure is `speed: "fast"`.